A configuration file that stores a single model string for "AWS" is too coarse, because the three Amazon-related ways of calling Claude Sonnet 5.5 each name it differently. Claude Platform on AWS expects the bare `claude-sonnet-5-5`, the same string taken by the Claude API, Microsoft Foundry and both the Google managed and Anthropic managed versions of Claude Models on Google Cloud. For Amazon Bedrock (bedrock-runtime) the string is `global.anthropic.claude-sonnet-5-5`, and for Amazon Bedrock it is `anthropic.claude-sonnet-5-5`.